A developer who wants a working, trustworthy test of a Claude-powered app can have Claude build one through a guided interview. Claude asks what should be measured, proposes test inputs and a grading method, and waits for approval of both. What comes out is an eval that actually runs against the app, as opposed to an essay on evaluation. The way to start this process is the `claude-api` skill's `/claude-api build-eval` command.